**I maintain my own plugin marketplace on GitHub and hand out VS Code install links for Claude Code. How do I make a link target a particular branch or tag?**

Add `%23` and the branch or tag name to the end of the `marketplace` value in the Claude Code VS Code extension's `install-plugin` URL. This pinning applies to marketplaces outside the `anthropics` GitHub organization.

With placeholder values, a pinned link looks like this:

```text
vscode://anthropic.claude-code/install-plugin?plugin=my-plugin&marketplace=owner/repo%23my-branch
```

Replace `my-plugin` with the plugin's name as your marketplace lists it, `owner/repo` with the marketplace's source, and `my-branch` with the branch or tag. The part before `%23` must be the source, because a marketplace's name isn't accepted in that parameter.